**Most of our Claude Managed Agents sessions can follow the workspace default geography, but I'd like a single run served from the US. What's the call in Python?**

Override `model` for that session and include `inference_geo`, the field that pins which geography serves its model requests:

```python
session = client.beta.sessions.create(
    agent={
        "type": "agent_with_overrides",
        "id": agent.id,
        "model": {"id": "claude-opus-5-6", "inference_geo": "us"},
    },
    environment_id=environment.id,
)
print(session.agent.model.inference_geo)
```

The model `id` appears again because the override replaces the agent's `model` object entirely. The response echoes the geo at `session.agent.model.inference_geo`, and the value is checked against the workspace's `allowed_inference_geos` at creation. Full replacement also drops the agent's `effort`, so add it to the same object if you need it. Managed Agents is in beta, and on Amazon Bedrock most session samples need changes.